**Tried reading a file ID straight off the first content block after running the `pdf` Agent Skill in Python, with no luck. What's the correct traversal?**

The ID is nested, so loop over all of `response.content` from the Claude Messages API and check types at two levels:

```python
file_id = None
for block in response.content:
    if block.type == "bash_code_execution_tool_result":
        if block.content.type == "bash_code_execution_result":
            for output in block.content.content:
                file_id = output.file_id
```

The outer check selects results from the code execution tool's Bash sub-tool, which runs the Skill's code. The inner check confirms the result type before iterating over `block.content.content`, whose `bash_code_execution_output` items hold `file_id`. These are the types that current code execution tool versions return. `file_id` stays `None` when no output is found, so test it before downloading.